Charts and slide decks that Claude produces for a sales team get downloaded by a small service and saved on the company's server. The first draft writes each file under whatever name came with it. A name containing directory parts could place the file somewhere the developer never intended.

That risk is a path traversal attack, and it applies when saving files downloaded from the Claude API's code execution tool, which runs code in a sandboxed container. Always sanitize the filename before writing to disk: use `os.path.basename()` in Python or `path.basename()` in TypeScript, which keep only the final name. Write the files to a dedicated output directory as well. In Python, with `filename` holding the downloaded name:

```python
import os

safe_name = os.path.basename(filename)
target = os.path.join("outputs", safe_name)
```